**Worked example: three sessions left alone over a two-week break**

A team runs self-hosted Claude Managed Agents on Docker Compose, has not changed the idle settings in `.env`, and goes away for 14 days. Each session has its own volume at `/workspace`, the agent's working directory. A sandbox stops when its session is idle, and the next sandbox finds the same files, provided that the volume still exists. What does the team come back to?

**Session A asked the client a question.** Its agent made a tool call that the team's client has not answered yet. A session that is waiting for your client or a worker to answer a tool call keeps its volume for the whole wait. On day 14, everything in `/workspace` is still there.

**Session B finished its turn.** It is idle with no tool call waiting, so the stack removed its volume 7 days after that last turn. The session can still continue. It gets new clones of its Git repositories and none of its other files, so a draft saved only in `/workspace` is gone.

**Session C ended by a failure.** Someone archived it before leaving and expected the usual removal within about 1 hour. Failed sessions follow a different rule: the volume goes 7 days after the last turn, even when the session is archived.

For comparison, archiving session B on the way out would have removed its volume within about 1 hour, and deleting it would have done so within about 2 hours.